A Python developer building a sales CRM already defines leads as Pydantic models. Today she hand-writes a matching schema and converts Claude's text into objects herself.

For JSON outputs, a structured outputs feature, the recommended method in the Anthropic Python SDK is `client.messages.parse()`, with the Pydantic model passed as `output_format`:

```python
from pydantic import BaseModel
# ...

class ContactInfo(BaseModel):
    name: str
    email: str
    plan_interest: str
    demo_requested: bool

client = Anthropic()

response = client.messages.parse(
    model="claude-opus-5-6",
    max_tokens=1024,
    messages=[{
        "role": "user",
        "content": "Extract the key information: John Smith (john@example.com) wants a demo of the Enterprise plan.",
    }],
    output_format=ContactInfo,
)

print(response.parsed_output)
```

The SDK performs four steps: it transforms the model's schema, sends it as `output_config.format`, validates the response, and returns the parsed model in `response.parsed_output`. Her hand-written schema and conversion code can go, because the lead arrives as a `ContactInfo` object.